A freelance developer has just inherited a client's Zoom integration, and three things seem wrong at once. Incoming notifications are rejected, some get handled twice, and a new endpoint can't be switched on. She wants one short checklist before digging through long documentation.

The Zoom plugin, found in the partner-built folder of Anthropic's knowledge-work-plugins GitHub repository, has a webhooks skill that includes such a checklist. The file is `partner-built/zoom-plugin/skills/webhooks/troubleshooting/common-issues.md`, titled "Common Issues", and it offers quick diagnostics for Zoom Webhooks integrations. It covers three problems, which match her three symptoms:

1. Signature verification fails, showing as a 401 or "Invalid signature".
2. Timeouts, retries and duplicate events.
3. URL validation fails, so the endpoint can't be enabled in Marketplace.

Each entry lists causes or a symptom and then a fix. The signature and URL validation entries also point to `verification.md`.